**Is the separate Claude Science app going away?**

Yes. On December 2, 2026, Anthropic's Claude changelog announced that access to Claude Science through the standalone Claude Science app would close. The same entry said access to Claude Science, which was labeled beta, was rolling out inside Claude itself, both on the web and in the Claude desktop app. The entry describes a change in where people reach Claude Science. The product continues, but its home shifts from a dedicated app to Claude on the web and desktop.